**A shared budget of 300 requests per minute**

Every `GET` request and every validation request to Anthropic's Plugins API draws on one allowance of 300 requests per minute. The count is kept for the organization where the key was created, and a key that has no organization of its own counts against the parent organization. A script in a Claude Enterprise organization that pages through versions with List Plugin Versions (`GET /v1/organizations/plugins/{plugin_id}/versions`) therefore spends from the same allowance as those other calls.